The board-minutes skill in Anthropic's corporate-legal plugin does not attend the board or committee meeting, and it does not capture discussion in real time. It drafts minutes from two inputs: meeting materials and attorney input. The materials it asks for include the agenda, pre-read documents, board slides and any management presentation.